An attribute named `claude.project.client` from Claude Desktop on 3P (third-party deployments) comes from a tag called `client`, and it keeps that form on chats and sessions as well as projects. Administrators define such tags so that users can label projects, plus chats and sessions when permitted, for the collector or the model provider. A tag's `name` is mandatory and may use letters, digits, dots, hyphens and underscores, 64 at most. The definitions are objects in the array `usageTags`, shown as "Tags", a beta key introduced in version 18.57950.0.